**Q: I installed the SDK ages ago. Am I good to start reporting cost by project tag, and how do I know our org even has tags?**

Update first. Reports by project tag in the Usage and Cost Analytics API (beta, Claude Enterprise organizations only) call for the latest version of the SDK or the `ant` CLI, if you use either one.

You also need access to project tags, the key-and-value labels placed on claude.ai projects. The support article "Track spend by cost code with project tags" explains who has access, how to set tags up, and which products record a project. Beyond that, have a tag key, tagged projects and an Analytics API key with the `read:analytics` scope ready.